**Stored or effective settings: choosing `include_inherited` in Claude Tag**

Claude Tag's beta List Slack Workspaces endpoint (`GET /v1/organizations/claude_tag/slack_workspaces` in the Claude API) can fill each workspace's `settings` in two ways. The boolean query parameter `include_inherited` picks between them.

| The question | The parameter | What `settings` holds |
|---|---|---|
| What has this workspace saved for itself? | `false` or omitted | The values the workspace itself stores |
| What is in effect in this workspace? | `true` | The values that apply once the organization's Slack defaults are taken into account |

Choose `true` when the origin of each value matters, because every member of `sources` then names a settings level. A client that does so must handle a 503, which the request returns instead of resolving against a level that could not be read.

In `sources`, the members `enabled`, `environment_id`, `guest_policy`, `model` and `reply_mode` each carry one source or null. The `instructions` member is a list of all levels that add text, from the broadest onward in joining order, and it is empty if no level adds any.

Four of the source types answer the question of origin as follows. `slack_channel` points to the addressed channel through a `slack_channel_id` beginning `slch_`. `slack_workspace` points to one of the organization's workspaces through a `slack_workspace_id` beginning `slws_`. `slack_default` stands for the organization's Slack defaults and has no identifier. `default` says that no level sets the value, so the built-in default applies.

For `reply_mode`, the source is the channel when the channel stores a mode. With `include_inherited=true` and nothing stored, the source is `default`.